**`stop_reason` `tool_use` alongside an unanswered server-side call**

`stop_reason: "tool_use"` keeps its usual handling on the Claude Messages API even when the response also has a server tool call or MCP connector call with no result. Answer all the response's `tool_use` blocks in one `user` message. With async tools, a call's first result there may be a running result, unless Claude's code made the call:

```json
{
  "role": "user",
  "content": [
    { "type": "tool_result", "tool_use_id": "toolu_02", "content": "config.yaml updated" },
    { "type": "tool_result", "tool_use_id": "toolu_03", "status": "running", "content": "Test run started" }
  ]
}
```

Add no text blocks, and don't hold a wait call.